**Nudge message format and content (advisor tool, Python)**

A nudge is an ordinary `user` entry in `messages`, appended only when the executor model has not yet consulted the advisor in Claude's beta advisor tool (header `advisor-tool-2026-03-01`). Its text asks for an advisor call before the executor commits to an approach, provided the task involves a non-obvious design decision or a failure mode that has not been ruled out.

```python
NUDGE_TEXT = (
    "You have not consulted the advisor yet. If the task has a non-obvious "
    "design decision or a failure mode you haven't ruled out, call advisor "
    "now before committing to an approach."
)
messages.append({"role": "user", "content": NUDGE_TEXT})
```

It targets Haiku executors; Opus executors should not receive it.